**Eight long documents, a 13,749-token finish**

Reading eight review files of about 27,000 tokens each, a research agent finished its synthesis in 13 turns with only 13,749 tokens in context; the highest recorded level was 169,938. Ten context events happened along the way: nine clearings of old tool results and one compaction into a summary. This was the Claude Cookbook's session of March 20, 2026 that layered three Claude API primitives, namely `clear_tool_uses_20250919`, `compact_20260112` and the memory tool, using beta flags and demo-tuned thresholds.